**Q: I came across something called Informatica in the Claude marketplace. What is it?**

It is a plugin for Claude, and its marketplace listing sums it up as "Governed catalog discovery for Informatica Intelligent Data Management Cloud." The listing attaches the abbreviation CDGC to that description. Catalog discovery here means searching an enterprise's data catalog, the inventory of its data assets, and reading the governance information recorded about them. With the plugin, you ask Claude in ordinary language to locate things such as tables or glossary terms, and to report who owns them or which policies apply. The guidance it gives on safe usage is grounded in the catalog's metadata and comes before any data is queried.